A deadline 14 days out is orange, not red, and one 45 days out is yellow, not orange. Those placements follow from three half-open urgency bands, red 0–13 days, orange 14–44 days and yellow 45–89 days, drawn so that no boundary day (14, 45 or 90) is counted twice. They organize the 90-day report of upcoming contract deadlines that Anthropic's renewal-tracker skill, part of the claude-for-legal commercial-legal plugin, produces by default and calls Mode 2.